**Q: Am I right that Anthropic's marketing plugin puts the customer's result directly in a case study's title?**

That is right. The plugin's `content-creation` skill uses the title pattern "[Customer] achieves [result] with [product]".

Below the title sits a snapshot, a sidebar or callout box listing the customer name, industry, company size, product used and key result. The story then moves through the challenge the customer faced, the solution (what was implemented and how), and results given as quantified outcomes with specific metrics. A customer testimonial quote comes next, and a call to action (CTA) such as learn more, get a demo or read more case studies ends the piece.